"Hard product ceiling" is the term for a limit that a Claude app's flow must not exceed, for example "must answer in under 10 s". The moment to identify one is while choosing the eval's side-channel metrics, the per-case measurements besides output quality that include latency, cost and output length. In `/claude-api build-eval`, the app's owner is asked about such ceilings together with the question of which metrics matter for the flow.